**EFS eligibility on Claude Platform, by offering type**

Eligibility for Enterprise Frontier Safeguards (EFS) on Claude Platform applies differently to the two kinds of offering. A promptable offering, with open-ended instructions and output, can serve with EFS only end customers (your own customers) who are eligible when you first serve them with EFS. A non-promptable offering, whose limits guardrails enforce, can serve all its end customers. Among those, only the ones who store their own safety data and review their own Safety Cases have to be eligible. For EFS on a cloud platform, including Claude Platform on AWS, start with the requirements for each kind of offering.